An investment analyst once calculated how far a family's portfolio had strayed from its target, then found that the underlying data had been incomplete. He now asks of any new tool whether it tests the inputs before doing arithmetic on them.

Claude for Financial Advisors, a plugin for Claude Cowork, has a component for this named `holdings-sanity`. It runs seven data-sanity checks over one household's holdings and performance data. The checks include temporal, magnitude, aggregation, reconciliation and completeness checks. Timing is part of its definition: the checks run before any drift or tax figure is computed from that data. Drift here means a portfolio's movement away from its intended allocation. Each run covers the data of a single household.